Forty-five minutes of interviewing, another hour of writing up, and more time finding the issues: that is what one intake might cost a law school clinic student, according to Anthropic's legal-clinic plugin, and the waitlist grows in the meantime. To move student hours from transcription toward analysis, the plugin has a skill that gives the conversation a structure, generates the write-up, catches issues across practice areas and raises conflict flags. That skill is client-intake in the anthropics/claude-for-legal repository, and it ranks intake among the biggest bottlenecks clinics face.